**Before migrating our agent to message threads: we rely on context editing and compact the conversation whenever we choose. What would we lose?**

Most of both. Message threads are in beta, and they don't support compaction on demand or most context editing. What they accept is one form of threshold compaction, meaning compaction triggered at a token threshold. That support applies on the Claude API, Claude Platform on AWS, and Claude in Microsoft Foundry.

Weigh that against what threads provide. They stop the conversation from being resent while a thread lasts, which lowers time to first token but not cost. If choosing the moment of compaction is central to your design, threads can't provide it.